**Q: I've clicked through all of Zoom Marketplace looking for the JS and WASM URLs for the Probe SDK. They're in there somewhere, aren't they?**

They aren't listed as Marketplace values. According to the environment variables hub in the Zoom plugin (a partner-built Claude plugin in the anthropics/knowledge-work-plugins repository), `PROBE_JS_URL` and `PROBE_WASM_URL` are Zoom Probe SDK variables whose values come from your side. They point to the Probe SDK assets hosted by your own app or CDN, or they come from your bundler's output paths.

```
PROBE_JS_URL=your_hosted_probe_js_url
PROBE_WASM_URL=your_hosted_probe_wasm_url
```

Check where your app, CDN or bundler puts the Probe SDK assets, then fill in both `.env` keys from those locations.